**Q: If Claude returns several tool calls in one Messages API response, I should always fire them off concurrently, right?**

Not always. Your loop must run every tool call and return a result for each, but how it schedules them depends on what the tools do.

Running them at the same time is usually safe when they only read data and don't depend on each other. Looking up a project's status, the weather at a site and the state of a permit fits that description. When tools change data, or must go in a set order, it might be better to run them one after another. In both cases, send one `tool_result` block per call, all in the next user message.